**I reused a working Analytics API query with our new tenant-wide key, and now it says a parameter "is not available to a tenant's key". What changed?**

The type of key changed, and some parameters can't be used with it. In Claude for Government, a tenant usage key (beta) reads usage and estimated cost across a tenant's organizations and doesn't return members' names, email addresses, or IDs. The member parameters `group_by[]=actor`, `actor_ids[]`, and `exclude_deleted_users` return a 400 error with this key. When you get the 400 message `<parameter> is not available to a tenant's key`, the placeholder is the parameter's name. Remove that parameter from the request, or send the request with an organization's key if you need it, for example for figures by member.